**Choosing where a refused Claude request gets retried**

A safety classifier can decline a request to a Claude model, and that outcome is called a refusal. An application that still wants an answer has three places to put the retry: in the API, in the SDK, or in its own code.

*Let the API retry.* Server-side fallback, a beta feature, reruns the refused request on another model within the same API call. The user waits for a single round trip, the codebase needs no retry logic, and the response states which model answered. Pick it if any of these describes the project:

- One request should produce an answer even when the first model declines.
- Nobody wants to maintain a current list of fallback models.
- The team has tested a particular model and wants that one to take over.
- The app calls the API over plain HTTP, or from a language that has no SDK.

*Let the SDK retry.* Client-side fallback suits a developer who wants the SDK to perform the second attempt. It is also the option when server-side fallback isn't offered for the model or platform in use. The server-side beta covers two platforms, the Claude API and Claude Models on Google Cloud (Anthropic managed), and a fixed set of models.

*Retry in application code.* When the replacement model depends on the app's own logic, the app sends the refused request to another model itself.

One more check comes before any of these: which API the app uses. Server-side fallback exists only on the Messages API. An app built on Managed Agents can't use it and has to handle the refused turn separately.